**Decision guide: choices that Claude Code 2.1.333 gives the user**

Claude Code 2.1.333 added several options. This guide matches each goal to its control.

**You want fewer extras in the terminal.** Open `/plugin`. The terminal progress bar, which now follows the tab's busy status, became a built-in plugin, as did `/radio`, spinner tips and the tab title's busy mark. The spinner and turn-end words became a built-in mod, an extension that ships with Claude Code. All of them can be turned off there.

**You want to preview a different VS Code panel.** The `claudeCode.newLook` setting lets you try a new look. Expect no change until you reload.

**A message from another session is being held.** VS Code shows Deny, Deliver and Always deliver buttons. Version 2.1.332 had added "Always deliver" to the prompt for held messages, and 2.1.333 added the three buttons to VS Code.

**The Claude apps gateway no longer accepts your session.** Use the Sign in link that the VS Code error now contains.

**You need debug output in VS Code.** Choose log level Debug. After start-up, the output log shows Claude Code's debug lines only at that level.

**You are building a link that carries a prompt.** Keep the prompt to 5,000 characters or fewer, because `vscode://anthropic.claude-code/open` links refuse anything longer.